**Expert knowledge that most requests don't need**

Rafael, a database administrator, wrote two pages of rules for schema changes and pasted them into the main instructions of his company's Claude Agent SDK assistant. Now requests about front-end bugs carry all that SQL guidance as well.

The rules belong in a subagent, a separate agent instance that the main agent spawns for a focused subtask. Each subagent can have a tailored system prompt with its own expertise, best practices and constraints. A `database-migration` subagent can hold detailed knowledge of SQL best practices, rollback strategies and data integrity checks that would be unnecessary noise in the main agent's instructions.

In Python, Rafael passes this to `ClaudeAgentOptions`:

```python
agents={
    "database-migration": AgentDefinition(
        description="Database migration specialist. Use for schema changes.",
        prompt="You are a migration specialist. Follow SQL best practices, plan rollbacks, and check data integrity.",
    ),
}
```

His two pages go into `prompt`.